The value `"enabled"` for `thinking.type` turns on extended thinking in the Claude API, the mode whose depth comes from a fixed `budget_tokens` budget. Claude 4.7 and later models reject this value and return a 400 error. As a result, a migration to adaptive thinking cannot be rolled back on those models, Claude Opus 5.6 among them. Their requests keep the `"adaptive"` type and control depth through `output_config.effort`, as these Python SDK arguments to `client.messages.create` show:

```python
thinking={"type": "adaptive"},
output_config={"effort": "high"},
```